**Forum thread: "Nothing picks up the request when Claude Haiku 5.5 declines"**

**Question.** My help-desk bot runs on `claude-haiku-5-5` through the Claude API. A response came back with `stop_reason: "refusal"`, and no other model answered in its place. What should my code do?

**Answer.** That stop reason means the model declined the request. Claude Haiku 5.5 has no server-side fallback (a retry on another model that you don't have to code), so the retry is yours to write. A missing server-side fallback is one of two reasons to build the retry by hand. The other is needing custom logic.

Three things belong in your handler:

1. **Resend.** Check `stop_reason`, and on `"refusal"` send the same request to a second model such as `claude-sonnet-5-5`. Another model can usually answer. Skip this step if the refusal's category, found in `stop_details`, is `reasoning_extraction`, which needs a different prompt.
2. **Stay with the model that answered.** In the Python SDK, `response.model` identifies it. Save that value on the conversation record, and send the user's later turns to the same model.
3. **Write your own decline message.** "Usually" leaves room for every model on your list to say no. In that case the last refusal stands, your loop finishes holding `refusal`, and the bot displays wording that you supply.

**Follow-up.** We may move the bot to Microsoft Foundry. Does this carry over?

**Answer.** Yes. Retrying a refused request on another model is stable on Microsoft Foundry, just as it is on the Claude API.